Hardcoded reference tables are ruled out as the basis for comparing a company's AI governance with the law; the comparison has to rest on requirements that have been researched. For every AI regime currently operative in the jurisdictions of the user's regulatory footprint, that research covers who is in scope, the applicability thresholds, how risk tiers are defined, the substantive obligations, how the regime is enforced, and its effective dates. Anthropic sets this six-point research step for Claude before the workflow begins in reg-gap-analysis, a skill of the ai-governance-legal plugin in anthropics/claude-for-legal.